**Q: I'm a security engineer who dreads front-end work. Was there a specific moment when Anthropic's Jackie Bow changed her mind about what Claude Code could do for someone like her?**

There was, and it involved a button. Jackie Bow, technical lead of Anthropic's Detection Platform Engineering team, asked Claude Code to add a button to the interface of CLUE (Claude Looks Up Evidence), the detection and response platform her team was building. She expected the familiar slog of JavaScript frameworks and CSS debugging. By Anthropic's account, Claude Code implemented the feature immediately and did it better than she would have. Bow described the effect this way: "That was when I realized I'm not bound by my own technical limitations anymore. I can build whatever I can think of."